**Q: I use Anthropic's command-line tool from the anthropics/anthropic-cli repo and want to move up to version 2. I figured the repo would have step-by-step upgrade instructions, but I only found a pointer elsewhere. Where are the actual steps?**

They're in the Claude API docs. To upgrade the Anthropic CLI (the command-line tool in the anthropics/anthropic-cli repository) to version 2, follow the migration guide published there. The repository's own migration note doesn't list the steps. It sends you to that guide, so you haven't overlooked anything in it. Open the Claude API docs, find the CLI's migration guide for version 2, and work through it as you upgrade.